In self-hosted Claude Managed Agents, the Kubernetes RuntimeClass for sandbox pods picks their runtime and also picks their nodes. For `runc`, the standard container runtime, the node choice comes from the `scheduling` block:

```yaml
scheduling:
  nodeSelector:
    cma.anthropic.com/sandbox-node: "true"
  tolerations:
    - key: cma.anthropic.com/sandbox-node
      operator: Equal
      value: "true"
      effect: NoSchedule
```

Keep this block in the `runc` RuntimeClass. Removing it allows sandboxes to run beside your other workloads.